**Q: Claude Tag bundle has repos in it. How do I point it at a channel vs. the whole Slack?**

Open the bundle from the **Bundles** tab under **Claude's access** in **Organization settings > Claude Tag**, and use its **Where it applies** area. The control depends on the scope you want:

- **Every workspace and channel:** turn on the switch in the **Slack** row.
- **One workspace:** turn on the switch in that workspace's row.
- **One channel:** click **Add place**, choose the channel under **Where**, and click **Add**.

Finish by clicking **Save changes**. These places determine which channels can use the bundle's repositories, so a channel the bundle doesn't apply to can't reach them through it.